**Our chat widget opens with a canned bot greeting before the visitor types anything. Can that greeting be the first item in `messages` when we call the Claude Messages API from TypeScript?**

No. The first message in the `messages` array must have the role `user`, so an `assistant` greeting cannot sit at index 0. Begin the array you send with the visitor's first message, and let assistant turns come after it:

```typescript
const messages: Anthropic.MessageParam[] = [
  { role: "user", content: "My name is Alice." },
  { role: "assistant", content: "Hello Alice! Nice to meet you." },
  { role: "user", content: "What's my name?" },
];
```

If you trim old turns from a long history, apply the same check afterward: whatever entry ends up first has to be a `user` message.